**My agent's model supports async tools, so why is the create rejected?**

*I enabled async tools on a Claude Managed Agents session and got `async_tools_unsupported`. My main agent's model is fine. It lists another predefined agent, but that one never gets started. Surely it's irrelevant?*

It counts. When you enable async tools, which let the agent keep working while calls run, the API checks support on the agent's model after any overrides. It also checks the model of each predefined agent that your agent lists, including one the session never starts. An unsupported model on that unused agent is enough to fail the check. Look at any model override too, since the overridden model is the one tested. The advisor's model isn't checked, so you can rule that one out.